After listing his project's choices, a postdoc in a kidney biology lab finds he has committed to the organism, the imaging method and the disease target. He wonders whether three commitments is a lot. The diagnostic summary in the Parameter Fixation Strategy skill, part of Anthropic's bio-research plugin, rates a project by counting its fixed parameters, meaning the defining choices that must stay as they are.

The scale has three boxes. More than 2 fixed parameters is Too Many, 1–2 is Just Right, and 0 is Too Few, meaning too broad. The postdoc's three land in Too Many. The summary also has him count and list the fixed parameters, name the primary one ("the one that matters most"), and record the reason for fixing it, such as expertise, passion, resources or something else.